**Q: I'm new to Zoom development and need to manage Zoom Rooms for our phone setup. How much of that does the Zoom Phone API cover?**

The Zoom Phone API reference in the Zoom plugin's rest-api skill, part of the GitHub repository anthropics/knowledge-work-plugins, lists 10 operations under its Zoom Rooms tag. Every one of them sits under `/phone/rooms`. For the rooms themselves, there are operations to list, add, get, update and remove them, and the listing comes in two forms, including one for rooms without a Zoom Phone assignment. The remaining four operations assign or remove a room's calling plans and assign or remove its phone numbers. Paths are relative to the base URL `https://api.zoom.us/v2`.